Rehearsal schedules for a youth orchestra are built with Claude Opus 5. The developer turned the work level to the top, switched reasoning off to save time, and got a 400. He also hoped to log the model's reasoning word for word.

Claude Opus 5 supports the full `effort` ladder through `max`, effort being how hard the model works. Disabling thinking is allowed on only part of it:

| `thinking` | Effort | Result |
|---|---|---|
| omitted or `{type: "adaptive"}` | any level through `max` | adaptive thinking |
| `{type: "disabled"}` | `high` or lower | thinking off |
| `{type: "disabled"}` | `xhigh` or `max` | 400 |

For hard schedules he can keep `max` and omit `thinking`, which is equivalent to `{type: "adaptive"}`. For quick ones he can disable thinking at `high` or lower. The verbatim log is impossible, because Claude Opus 5 never returns raw thinking tokens.